A museum's exhibit-label generator receives a flow of updates from its assistant, but the developer's loop prints them all alike and has no rule for when to quit. She needs to separate the assistant's words from its actions and spot the finish.

Claude Managed Agents (beta) labels each streamed event with `event.type`. An `agent.message` event holds blocks in `event.content`; read `block.text` from those whose `block.type` is `"text"`. An `agent.tool_use` event reports the tool in `event.name`, for example `write` or `bash`. The `session.status_idle` event means the agent has finished, so the loop should break there.

In Python, `stream` comes from `client.beta.sessions.events.stream(session.id)`, opened before the user message is sent:

```python
for event in stream:
    match event.type:
        case "agent.message":
            for block in event.content:
                if block.type == "text":
                    print(block.text, end="")
        case "agent.tool_use":
            print(f"\n(tool: {event.name})")
        case "session.status_idle":
            print("\nLabels done.")
            break
```